**Q: I'm writing a script that benchmarks successively cheaper Claude tiers. Can it start every tier at the same effort level?**

No. The default effort level and the supported range both vary by Claude model, so a single hardcoded starting level is the wrong design. Each time the script drops a tier, confirm which effort levels that tier supports, reset effort to that tier's own default, and sweep down from there one notch at a time against your eval. The script also needs a branch for tiers with no `effort` support: there is nothing to sweep on those, so evaluate the tier at its single default only.